**Design note: a minimal request body for the GitHub Actions issuer**

*Context.* Our organization wants Anthropic to trust GitHub Actions as an OIDC issuer for workload identity federation. Registration goes through the Claude API's beta endpoint `POST /v1/organizations/federation_issuers`, called with an `org:admin` OAuth access token (Admin API keys are refused).

*Decision.* Send the two required fields and nothing else:

```json
{
  "issuer_url": "https://token.actions.githubusercontent.com",
  "name": "github-actions"
}
```

*What the omitted fields become.* Without `jwks`, keys are resolved through OIDC discovery. Without `check_jti`, single-use enforcement is `true`; it covers only assertions that have a `jti` claim. Without `max_jwt_lifetime_seconds`, the limit is 3600 seconds. The example response for this body confirms the first two, reporting `discovery` for `jwks.type` and `true` for `check_jti`.

*Consequence of discovery mode.* The `jwks` object returned for this mode lists `ca_cert_pem` and `discovery_base` next to `type`. We set no `discovery_base`, so the issuer URL must be publicly reachable over HTTPS for Anthropic to fetch the discovery document. The alternatives, `explicit_url` (a fixed JWKS URL) and `inline` (a static key set), use the issuer URL only to match the JWT's `iss` claim.

*What to monitor.* Anthropic polls the issuer's keys and reports progress in `poll_status`:

```json
"poll_status": {
  "consecutive_failures": 0,
  "last_fetched_at": "2019-12-27T18:11:19.117Z",
  "next_poll_at": "2019-12-27T18:11:19.117Z"
}
```

`consecutive_failures` is numeric, while `last_fetched_at` and `next_poll_at` are timestamps. Monitoring has to tolerate a null `poll_status`, which can occur before polling starts or when the status is temporarily unavailable.